**Where do I set tool permissions for a plugin's MCP server?**

*I want to control which tools Claude may call on a server that comes with a plugin in Claude Desktop on 3P. Do I have to redefine the whole connection myself?*

You don't. Two keys accept permissions, and both need the server's name exactly as the plugin's `.mcp.json` declares it:

- `orgPluginSettings`: add the server by name.
- `managedMcpServers`: add an entry with `"transport": "policy-only"`, the server's `name`, and a `toolPolicy`.

A policy-only entry carries permissions and connects to nothing. Once it exists, Claude Desktop ignores `orgPluginSettings` for that server, so settings left there no longer count. The permission values are `"allow"`, `"ask"`, and `"blocked"`.